**Can we just archive a leaked "This is a beta tunnel" MCP tunnel now and restore it later?** *Research preview tunnel in claude.ai, and we want access cut quickly.*

There is no restoring it, because archiving is permanent. It is also the third step, not the first. After any leak on a tunnel with that banner, an Owner works in this order:

1. On the **Tunnels** page, revoke each active Tunnels API key with **Manage keys** under **Tunnels API**.
2. In **Organization settings > Connectors**, remove each custom connector that points at the tunnel domain.
3. Archive the tunnel.

Those three actions cut off the tunnel's access. Follow them by contacting your Anthropic account team.